**Linked billing and service tiers**

Linked billing is a Messages API feature that lets a developer's customers pay for the Claude usage in the developer's product through their own Claude organization. Service tiers are a Claude Platform feature that lets a request use the Priority Tier capacity of the developer's organization. Linked billing concerns who pays for usage, and service tiers concern which capacity a request can use.